**Q: I've used review bots that only stare at the diff and dump one long comment at the bottom. How does Code Review in Claude Ship work, and where does its feedback show up?**

Code Review, the Claude Ship agent whose job is finding problems in GitHub pull requests, reads a change together with the code around it. It looks for issues such as logic errors, security vulnerabilities, and broken edge cases. Its findings appear as inline comments on the lines they concern, ranked by severity, so you can see which ones matter most. Pushing fixes is the role of another Claude Ship agent, PR Steward. Code Review is generally available on Team and Enterprise plans, and because it uses AI, it may miss bugs or vulnerabilities.